**What comes back when regenerating an org webhook secret on the Claude API succeeds? Do I have to activate the new secret afterward?**

A `200` response from `POST /v1/organizations/webhooks/{webhook_endpoint_id}/regenerate_signing_secret` holds a `BetaOrganizationWebhookEndpointSigningSecret` object. It has one field, a string called `signing_secret`:

```json
{
  "signing_secret": "signing_secret"
}
```

No activation step is involved: from that point on, deliveries to the webhook endpoint are signed with the new secret, and the previous one has already stopped working. Save the value when you receive it, because no other response will return it. Organization webhook endpoints are in beta, and the request must include `anthropic-beta: webhooks-2026-10-07`.